**Clearing both lists doesn't empty a Claude Tag Bundle's repository access**

This JSON body clears a Bundle's write access and read-only lists:

```json
{"repositories": [], "read_only_repositories": []}
```

Access that the lists never showed, such as to a personal account's repositories, survives it and has to be changed in claude.ai. Only one case can be handled through the API. If the GitHub App stopped reaching some repositories in an organization, adding that organization's wildcard entry, `owner/*`, drops access to them. Both behaviors belong to Update Bundle Repositories in the beta Claude Tag API, which is limited to Claude Enterprise organizations.